**What's the LiteLLM proxy config for keepalives with Claude thinking?**

*Staying on `/chat/completions`. Just need the key and value.*

The key is `sse_keepalive_ping_interval_seconds`, the value is `15`, and it goes under `litellm_settings` in the proxy's configuration file:

```yaml
litellm_settings:
  sse_keepalive_ping_interval_seconds: 15
```

It addresses a gap on LiteLLM's OpenAI-format routes such as `/chat/completions`. Those routes drop the empty events that the Claude API sends to hold a stream open while Claude thinks, so long thinking can end in a timeout. This setting is one of three ways to avoid that. The others are raising the client's timeout and using LiteLLM's `/v1/messages` route, and you need only one of the three.